**The Compliance API's org list shows the newest organizations at the top, right? I want to read the first item to find the one we just created.**

It's the other way around. `GET /v1/compliance/organizations`, the List organizations endpoint in Anthropic's Compliance API, sorts organizations by creation date in ascending order. The first item in the `data` array is the oldest organization under the parent, and the most recently created one comes last. To find a new organization, look at the end of the list. When the results span several pages, keep requesting pages until `has_more` is false and take the final entry. The `created_at` field on each organization lets you confirm the date.